**Q: If my request has web search on and Claude also runs its own analysis script in the sandbox, is that script billed separately from the search filtering?**

No, as long as the web tool is a current version. When a Claude API request includes `web_search_20260209`, `web_fetch_20260209`, or a later version of either, code execution in that request carries no additional charge beyond standard token costs. The waiver covers both kinds of work: the code behind dynamic filtering, where Claude filters web results before they reach the context window, and any code Claude runs directly, like your analysis script.

The condition applies per request. A request that uses the code execution tool without one of those web search or web fetch versions is charged at standard code execution pricing.